Message, batch, file, skill, and model requests to Claude Models on Google Cloud (Anthropic managed) aren't recorded in Cloud Audit Logs until you change a setting. The same goes for Claude Managed Agents resources, credential vaults among them, and most other routes. The fix is in the project's audit log settings, under the `claude.googleapis.com` service. Routes differ in the type they write to, so choose all of the types when you turn on what these requests need: Data Access logs.